To show one number for all the input in the context window, a Claude Code status line script doesn't need to add fresh input, cache writes, and cache reads itself. Claude Code already supplies that sum (`input_tokens` + `cache_creation_input_tokens` + `cache_read_input_tokens`) as `context_window.total_input_tokens`. For the output side, the latest response's output token count is available as `context_window.total_output_tokens`. Both fields arrive in the JSON on stdin.